A restaurant menu-costing tool carries a large system prompt of supplier prices and several tool definitions. It raises Claude's effort setting for full-menu reviews and lowers it for single dishes. The developer, considering a move from Claude Fable 5 to Claude Fable 5.2, asks how much cached content survives such a change.

For top-level effort, the value set for the request as a whole, the Claude API's prompt cache behaves differently by model. On Claude Opus 5, Claude Sonnet 5, Claude Fable 5, Claude Mythos 5 and earlier models, a change can miss on tools, system prompt and messages. On other models, Claude Fable 5.2 among them, tools and system prompt stay cached and only messages can miss.

It's still wise to plan as if any top-level effort change invalidates everything. Appended per-message effort keeps both parts cached.